**Keeping unlisted Claude workspaces from using an AWS KMS key**

An organization on Claude Platform may want only some of its workspaces to use a customer-managed encryption key (CMEK) held in AWS KMS. The setup policy does not make that distinction, since it opens the key to all workspaces in the Anthropic organization. The tool for the job is an optional key policy condition. It lists the permitted workspaces, and a workspace missing from it can't use the key.